**Worked example: checking one day of chat project activity with the Claude API**

Suppose an analyst wants to see how active each of an organization's chat projects was on one particular day. The Claude API operation that matches this question is Get Chat Project Usage.

First, the analyst checks that the question fits the operation. The question concerns a single day and asks for a project-by-project view. Get Chat Project Usage returns activity per project for a given day, so both conditions match.

Second, the analyst sets up the request. The HTTP method is GET, and the path is the following:

```
/v1/organizations/analytics/apps/chat/projects
```

Third, the analyst plans for paging. This endpoint uses cursor-based pagination, a scheme in which results are divided into pages and a marker called a cursor records where reading should resume. Under such a scheme, the first response may hold only part of the day's results, and the analyst continues from the cursor to read the remainder.

The whole task therefore rests on one Claude API endpoint: GET `/v1/organizations/analytics/apps/chat/projects`, named Get Chat Project Usage, which reports a day's activity for each project and pages through it by cursor.